Starting a Python project that calls the Claude API takes three shell steps. Create the folder with `mkdir claude-quickstart && cd claude-quickstart`. Set up and activate a virtual environment with `python3 -m venv .venv && source .venv/bin/activate`. With the environment active, add Anthropic's Python SDK, whose package name is `anthropic`:

```bash
pip install anthropic
```